**Connectors in Claude: architectures, sources and abilities**

A connector links Claude to an external tool or data source. An administrator of a Claude Enterprise deployment can describe any connector by how it is built, who builds it, and what it lets Claude do.

*How it is built.* Claude supports two connector architectures. Web-based connectors use Remote MCP, where MCP is the open standard that links Claude to outside tools. Desktop connectors are the second architecture.

*Who builds it.* Pre-built connectors are ready-to-use integrations with popular enterprise tools, and the pre-built web connectors run on Remote MCP. Three examples show the range. The Google Drive connector lets people access, search and reference Drive files in conversations. The GitHub connector covers browsing repos, reviewing PRs, searching code and managing issues. The Microsoft 365 connector reaches Outlook, OneDrive, Teams and other M365 services.

An organization with a proprietary or specialized tool can build the integration itself, by one of two routes. It can develop and deploy a Remote MCP server, which becomes a custom connector, or it can use MCPB tooling to produce an installable desktop extension.

*What it lets Claude do.* Reading data from a tool is one ability, and acting in the tool is another. Interactive Connectors are the connectors that let Claude take actions in external tools as well as read from them.

A company that keeps documents in Google Drive and orders in an in-house system would therefore use the pre-built connector for the documents and build its own integration for the orders.